A WebSocket MCP (Model Context Protocol) server in a Claude Code plugin goes through a five-stage connection lifecycle, as described in the plugin-dev toolkit's server types reference. First comes the handshake, a WebSocket upgrade request. The connection is then a persistent bidirectional channel. Messages are JSON-RPC over WebSocket. A heartbeat of keep-alive messages is the fourth stage, and the fifth is reconnection, which happens automatically on disconnect.